Preserved thinking makes an error the default Messages API result when the system prompt, tools, or messages preceding a prior thinking block (Claude's encrypted reasoning record) have been modified. It affects all accounts on Claude Fable 5.2 and Claude Mythos 5.2, plus accounts created on or after August 31, 2026 (00:00 UTC) on Claude Fable 5.1, Claude Opus 5.5, Claude Sonnet 5.5, and Claude Haiku 5.5. A modified request succeeds if the developer has opted in to dropping the affected blocks.